A nursing student is revising for an exam and keeps meeting blood test names he half remembers. He needs to know what each one measures, which tests are grouped together, and which are tracked for a particular condition. None of this involves his own results.

The Bloodwork plugin for Claude includes a skill for such lookups, called `bloodwork-reference`. It looks up blood tests in the Bloodwork reference and covers four kinds of information: what a marker (one measured item in a blood test) measures, its published reference ranges, the tests in a panel (a group of tests), and the tests followed for a condition.

Each of the student's questions matches an item on that list. The plugin's other skill, `bloodwork-own-results`, reads a person's own reports instead. Both come with the Bloodwork plugin, which he can add from its Claude marketplace listing with "Add to Claude".